**Q: Odd one. A Claude Design artifact publish event in our Compliance API feed names an actor who doesn't own the project, and there's a `dsmg_` ID on it. Is the log wrong?**

The log is consistent with a migration run. On a `design_project_artifact_published` activity from `GET /v1/compliance/activities`, the optional `design_systems_migration_id` field (for example "dsmg_01HX...") identifies the migration run that published the claude.ai artifact. When that field is present, `actor` is the member who started the run, and that person need not be the owner of the Claude Design project.

If no migration run published the artifact, `design_systems_migration_id` is omitted. Its presence is how you separate migration-driven publishes from the others.